Some requests to Claude on Amazon Bedrock are untouched by the `2026-10-21` API version that the latest Anthropic SDK sends by default. These are the requests in which the developer supplies `anthropic_version` in the body by hand, which is how `InvokeModel` works through an AWS SDK. Bedrock can be reached either that way or through Anthropic's client SDKs. In Python, one such AWS SDK is Boto3, installed with `pip install "boto3>=1.28.59"`.